# Timeline: plugins and sessions in Claude Code, January 17 to 23, 2026

Within one week, four Claude Code releases expanded plugin handling and brought new session features to VS Code. Items described as VS Code additions were released for that editor specifically.

**January 17, version 2.1.10.** Plugin listings in VS Code began to display install counts, and installing a plugin there began to show a trust warning.

**January 20, version 2.1.14.** VS Code users received a `/usage` command that displays current plan usage. The same release made two plugin additions that were not labelled as VS Code features. Plugins could be pinned to specific git commit SHAs, which allowed marketplace entries to install exact versions. The installed plugins list also became searchable: typing filtered it by name or description.

**January 22, version 2.1.16.** Native plugin management came to VS Code. OAuth users also gained the ability to browse remote Claude sessions in the Sessions dialog and resume them from there; that addition was stated for OAuth users.

**January 23, version 2.1.19.** Session forking and rewind were enabled in VS Code for all users.

Read by need rather than by date, the versions line up as follows. Managing plugins natively in VS Code points to 2.1.16, seeing a plugin's install count points to 2.1.10, installing an exact commit from a marketplace entry points to 2.1.14, and forking or rewinding a VS Code session points to 2.1.19.